An infrastructure engineer named Hana has a working prototype in which her application and its tool program share one machine and talk through standard input/output. Now several services at her company want those tools, and she would like to move the tool program to its own host and reach it over the network.

The Model Context Protocol (MCP) allows this because it is transport agnostic: the MCP client, which sits in the application server, and the MCP server, which provides the tools, aren't tied to one communication method. Besides standard input/output, they can connect over:

- HTTP
- WebSockets
- various other network protocols

An application server can, for example, hold an MCP client that talks both ways with a GitHub MCP server over WebSockets. Hana chooses one of these network methods for the link between each client and the relocated MCP server.